Of the five parts of Enterprise Frontier Safeguards (EFS) setup on Claude Platform, the fourth is **Policy for new workspaces**. EFS is in beta, and this part is optional. The policy is set once for the whole organization in the Claude Console, and with it you select the settings that new workspaces get, so that they use EFS controls. It comes after getting access, adding cloud resources and turning on EFS for a workspace, and before checking the setup.